Unpushed work on a self-hosted runner is at risk when retention deletes the Claude Tag session that produced it. Once **Retention period for Claude Tag sessions** (Enterprise plan) deletes a session the runner is still holding, the session is stopped, and a working tree or local branch created only for it is normally removed, just as when any session ends. What can preserve that work is your `post-session` hook, if it saves it.